**Review notes: a full eval report that renders but misleads**

A report was built with `build-report.mjs`, the full builder of the claude-api skill's `/claude-api build-eval` workflow, for a flow with a baseline and one variant. Before handover, the reviewer opened `report.html` and left four comments.

1. **Summary chart, y-axis.** One tick reads `6.838607594936709`. Ticks should be short, readable numbers, and a value like this one signals a missing formatter.

2. **Summary chart, direction.** The colour scale treats higher latency as the better outcome. Latency, cost and error rate are lower-is-better metrics and must be presented that way. Left alone, the chart gives anyone who opens it a backwards first impression.

3. **Metric panel.** The panel above the Eval table lists a metric by an id that nobody outside the project could decode. This panel should be readable without explanation, so the metric needs a `label`.

4. **Transcripts tab.** In two examples, an assistant bubble contains this text verbatim:

```
{"type": "tool_use", ...}
```

Tool calls and their results belong in separate cards. Raw JSON inside a bubble means that the trace writer, the part of the runner script that records each conversation, is emitting the wrong format. A single giant blob or missing turns would point to the same fault.

For the trace problem, correct the writer; `build-report.mjs <flow> --check` lints the traces without rendering the report. Display problems like the others are fixed in `_state.json` or in the runner's `grade` output. Either way the report has to be rebuilt afterward.